A civil engineering firm's budget report has two oddities: one surveyor appears to have a $75,000 Claude Enterprise cap, and many colleagues are missing. Both trace back to conventions that the Spend Limits API and the Usage and Cost Analytics API share.

All monetary values on both APIs are decimal strings in minor units, such as cents. An `amount` of `"75000"` in USD is therefore $750, and `cost.amount` from the cost endpoint needs the same kind of conversion.

Both APIs also paginate with an opaque cursor, a value the caller passes back without interpreting it. A report that reads only the first page can miss members. The developer should set an explicit `limit` and go through every page to cover the whole organization. The Spend Limits API is available to Claude Enterprise organizations only.